After losing four government bids to much larger companies, the owner of a small IT cabling shop asks whether there is another way into federal work besides competing for the whole contract.

There is, according to the grant-rfp-writer skill in Anthropic's Small Business plugin. Its reference file `opportunity_sources.md` lists prime contractor subcontracting pages among the places to look for federal contracting work. The reason it gives is that large primes carry small-business subcontracting obligations and publish opportunities.

The file makes two claims about these pages. It says small businesses consistently under-work them, and it says they often give a better win rate than bidding prime, meaning bidding as the main contractor. The wording is "often," not always. For the cabling shop, the practical step is to look at the subcontracting pages of large primes for work that fits the business.